The morning after a contractor was removed from a game studio's Claude Enterprise organization, the studio's offboarding tool can no longer find him in the roster. The developer wonders whether his past activity went away as well.

The roster is behaving as designed. The Compliance API List organization users endpoint (`GET /v1/compliance/organizations/{org_uuid}/users`) shows a person only while they are an active member, and removed users are dropped from the list immediately.

His history is still available. It remains queryable through the Activity Feed for the full retention window, indexed by the same `user_...` ID he had as a member, and the feed's `actor_ids[]` filter accepts that ID. Since the user list stops returning the record on removal, the offboarding tool can save each member's `id` with their email during its regular syncs and use the saved value later.